A developer prototyping a hiking planner in Python wants a minimal working request in which Claude finds the weather function by itself, before adding the many trail and gear functions planned for later.

The tool search tool on the Claude API lets Claude discover and load tools on demand. In this Python SDK request to `claude-opus-5-6`, the search tool entry has only `type` and `name`, and the deferred tool is a normal definition plus `"defer_loading": True`:

```python
client = anthropic.Anthropic()

response = client.messages.create(
    model="claude-opus-5-6",
    max_tokens=2048,
    messages=[{"role": "user", "content": "What is the weather in San Francisco?"}],
    tools=[
        {"type": "tool_search_tool_regex_20251119", "name": "tool_search_tool_regex"},
        {
            "name": "get_weather",
            "description": "Get the weather at a specific location",
            "input_schema": {
                "type": "object",
                "properties": {"location": {"type": "string"}},
                "required": ["location"],
            },
            "defer_loading": True,
        },
    ],
)
```

This uses the Regex variant, in which Claude constructs patterns to search the catalog. Further functions join the same array with the same flag.